**Backgrounds, layout and variation under `<frontend_aesthetics>`**

`<frontend_aesthetics>`, the system prompt sample that Anthropic offers with its frontend guidance for Claude Opus 4.5 and Claude Opus 4.6, tells Claude not to default to solid-color backgrounds. It asks for atmosphere and depth through layered CSS gradients, geometric patterns, or contextual effects matched to the overall aesthetic. Predictable layouts and component patterns are ruled out, as is cookie-cutter design lacking context-specific character. Claude is also told to vary between light and dark themes, fonts and aesthetics.